Comparing a Server Card (a remote MCP server's JSON description) with the live server needs a connection, so the MCP Inspector CLI marks that group, Consistency, as skipped on every hosting check. The browser probe from the web client is absent as well. Four groups do run: Document (reachable, v1 schema, `application/mcp-server-card+json` media type, HTTPS), CORS preflight, CORS on GET, and Caching (`Cache-Control`, `ETag`, 304 on revalidate). All five headings appear in the report printed by `--method server-card/check`.